Most messages to customers can be built in four parts. They open with 1-2 sentences of Acknowledgment / Context and continue with a Core Message of 1-3 paragraphs. Then come 1-3 bullets of Next Steps, stating the sender's actions and deadlines, any action needed from the customer, and the time of the next contact. A single Closing sentence signs off warmly but professionally and reinforces that the sender is available. This is the response structure given by /draft-response, a skill in Anthropic's customer-support plugin.